**iOS 26 and Claude's new look**

iOS 26 is the earliest version of iOS on which Claude's new mobile look is available, and later versions also qualify. An up-to-date app is the second condition. No setting has to be switched on; Anthropic's changelog states, "There's nothing to turn on." These conditions apply to the refreshed look that is rolling out gradually to Claude for iOS.